After a finished run of tau2-bench, Sierra's benchmark for agentic tool use, a research analyst wants the raw record: the score for the task and how the conversation ended.

According to the τ-bench setup guide of Anthropic's "Picking the Right Model" workshop, raw results go to `data/simulations/<timestamp>_.../results.json`, and `tau2 view` browses them interactively. Inside the file, each entry in the `simulations` list holds its reward at `reward_info.reward` and may carry a `termination_reason`. The guide's one-shot command picks the newest results file and prints both values for its first simulation:

```bash
python3 -c "import json,glob; p=sorted(glob.glob('data/simulations/*/results.json'))[-1]; d=json.load(open(p)); s=d['simulations'][0]; print('file:', p); print('reward:', s['reward_info']['reward']); print('termination:', s.get('termination_reason'))"
```

The list is populated only once the run finishes, so the command belongs after the process exits.